**Q: What if a customer's reply turns a bid into a no-bid? Does the RFQ intake just show the new result?**

It shows the new result and calls out the reversal. The customer-inquiry-intake skill in the Claude for Manufacturing plugin, which turns customer RFQs (requests for quote) into an intake form and a bid/no-bid recommendation, tells Claude to say plainly that the recommendation changed and why whenever an answer flips it. If a provisional bid depended on the material being 4130 and the customer confirms 4140, the reply should state that the call moved to no-bid and name that answer as the cause. The skill's reasoning: "A recommendation that silently reverses between two readings is worse than either version of it."